Prefill, a last assistant turn supplied by the caller, returns a 400 error on Claude Sonnet 5.6, and its replacement in the Messages API depends on the job it did. Where it controlled output format, use structured outputs, or for classification, tools with enum fields. Where it skipped preambles, request a direct answer in the system prompt. Where it headed off unwanted refusals, clear instructions in the user message are usually enough.